When an agent built on Claude Managed Agents (beta) must carry information from one session to the next, such as notes on a long-running project, the feature to use is a memory store. Two properties define it: it persists beyond any single session, and its scope is the workspace. Developers manage these stores with the `/v1/memory_stores` endpoints of the Claude API.